An administrator turned off the web search capability in claude.ai admin settings and allowed only two domains for a research team's Slack channel. Claude still returns web search results there, and he wonders whether the sandbox has a gap.

This is how Claude Tag works. No setting turns web search off for channel sessions, and the web search capability setting in claude.ai admin settings governs claude.ai chat, not channels.

His domain list doesn't apply either. Web search runs on Anthropic's servers rather than from the channel sandbox, so Domains entries and egress settings don't govern it. A search also opens no new path out of the sandbox, because search requests travel to Anthropic the same way the session's model traffic already does. The sandbox itself still reaches only allowed hosts.